`MCP_PROTOCOL_NEGOTIATION` decides whether Claude Code probes MCP servers for protocol revision 2026-07-28. The environment variable applies on the v2 MCP client runtime, outside compatibility mode. A value of `legacy` switches the probe off. A value of `auto` probes the server kinds that support probing. Left unset, Claude Code still probes those kinds, though it can skip some servers.

```bash
export MCP_PROTOCOL_NEGOTIATION="legacy"
claude
```